**Q: We built on the Cookbook moderation pipeline and want better accuracy in production. I was going to tune the rule engine. Is that the right place?**

Put the effort into extraction instead. In the pipeline from the Claude Cookbook guide "Content policy enforcement with Claude", extraction, the Claude call that turns content into typed fields, is the only nondeterministic stage when samples are measured against a ruleset. The rule engine never calls a model. Measuring the pipeline is therefore really an extraction eval.

Three things are worth tuning in production:

- **Field descriptions** in the extraction schema, which double as extraction instructions
- **Judge instructions**, the prose that defines each model-judged derived field
- **Image quality** of the creatives sent for extraction